A developer building a code-review bot gives a session a Git repository on her self-hosted Claude Managed Agents server. The repository's files are missing from the session, yet her client shows no error. The agent's tools run on a worker that she started locally with `ant beta:worker poll`.

That local worker doesn't clone a session's repositories. The session runs without them, and the client isn't told through any error.

This worker is meant for local experiments and nothing else. It holds the environment key, which the server accepts for every session in the environment, and it runs every session's tools in one process. For anything beyond an experiment, she should start one container for each session and run `ant beta:worker run` in it.